# Worked example: scopes for a front-desk app on Zoom Rooms

Suppose a developer is building an office app that invites visitors and books desks through Zoom's APIs. The scopes, which are the OAuth permissions attached to each endpoint, come from the granular-scopes reference in the Zoom plugin's OAuth skill, in Anthropic's knowledge-work-plugins repository.

**Visitors.** Sending an invitation takes `visitor_management:write:invitation`, and checking the visitor in takes `visitor_management:write:check_in`. To show the visitors at a location, the app adds `visitor_management:read:list_invitations`; to open one invitation by invitationID, it adds `visitor_management:read:invitation_details`. Changing and deleting invitations take `visitor_management:update:invitation` and `visitor_management:delete:invitation`. All six also exist with `:admin` appended.

**Reservations.** Booking uses `workspace:write:reservation`, with `workspace:update:reservation` and `workspace:delete:reservation` for edits and removal. One booking is fetched by reservationId with `workspace:read:reservation`, a workspace's bookings with `workspace:read:list_reservations`, and check-in or check-out runs on `workspace:write:events`. Each has an `:admin` variant. A screen showing a particular user's reservations is different, since that endpoint is listed only with `workspace:read:list_reservations:admin`.

**Desks.** Viewing a desk assignment takes `workspace:read:assignment`, and a location's hot desk usage takes `workspace:read:usage`, both with `:admin` forms. Setting or deleting an assignment takes `workspace:write:assignment:admin` or `workspace:delete:assignment:admin`, and a workspace QR code takes `workspace:read:qr:admin`.

**Room controller.** If the app also calls Config Zoom Room Controller Apps, it needs `zoom_rooms:write:zoom_apps:admin`.

A first version that only invites, checks in and books would request:

```
visitor_management:write:invitation
visitor_management:write:check_in
workspace:write:reservation
```